Suppose a container sets both `ANTHROPIC_PROFILE` and the Workload Identity Federation environment variables, and the client is constructed with no arguments. Provided neither `ANTHROPIC_API_KEY` nor `ANTHROPIC_AUTH_TOKEN` is set and the profile yields a credential, the Anthropic SDK authenticates to the Claude API with that profile. The reason is the SDK's ranking: constructor arguments come first, the API key or auth token variables second, an explicit `ANTHROPIC_PROFILE` third, the federation variables fourth, and the implicit active profile last. This first-match order of five tiers is called credential precedence.